**Q: Big monorepo, slow file matching in Claude Code. Does naming a folder in the pattern help?**

It does from version 2.1.336. That Claude Code release improved the speed of Glob, which finds files by pattern, in large repositories. When a pattern names a folder, Glob now searches only that folder. Take this pattern:

```
src/**/*.ts
```

Because it begins with the folder `src`, Glob in Claude Code 2.1.336 limits its search to `src`. The improvement is tied to patterns that name a folder, so patterns written in that form are the ones that benefit in a large repository.